**Same broken history, two teammates: one gets a 400 from the Claude API, the other gets a normal reply. How?**

Compare their values for `thinking.block_binding.prefix_mismatch_behavior`, which needs the beta header `thinking-binding-controls-2026-08-01`. It decides what happens when a thinking block fails the prefix check, meaning that something before the block changed after Claude wrote it. Suppose both add a `system` prompt on the third request of a `claude-opus-5-6` session. With `"drop_block"`, the API discards the invalid blocks, answers, and lists them as `thinking_dropped` entries in the response's `input_transformations` array. With `"error"`, that third request fails with the 400 error containing "The block is bound to a different conversation".

```json
{
  "thinking": {
    "type": "adaptive",
    "block_binding": {
      "prefix_mismatch_behavior": "drop_block"
    }
  }
}
```

Swap in `"error"` to reproduce the failure.